**We run lots of Google Cloud projects that call Claude. Can I link as many as I like for user profiles?**

No. The Verification Portal caps how many accounts or projects you can link for user profiles, the records whose IDs attribute Claude requests to your end customers. On Claude Models on Google Cloud (Google managed), every project that sends user profile IDs has to be linked to the organization that creates those profiles, so a large fleet of projects may run into the cap. The cap applies in the same way to AWS accounts linked for Amazon Bedrock. When you need more links than the portal allows, ask your Anthropic account team.